# How to give Claude a mouse and keyboard with the TypeScript computer toolset

This guide adds click and keyboard tools to a desktop driver and runs it with `claude-opus-5-6`. A driver is your subclass of `BetaAbstractComputerToolset20260801`, the beta TypeScript SDK class for the computer use tool. `Display`, `display` and `askUser()` below are your own code: a desktop wrapper and a function that asks a person.

**1. Set up the class.** Import the base class, `BetaComputerToolsetOptions` and `BetaToolsetCallContext` from `@anthropic-ai/sdk/helpers/beta/toolsets`. Have the constructor take `private display: Display` and `options: BetaComputerToolsetOptions = {}`, and call `super(options)`.

**2. Add the input tools.**

```typescript
protected override async left_click(
  ctx: BetaToolsetCallContext,
  input: BetaComputerLeftClickInput
): Promise<void> {
  await this.display.click(input.coordinate, input.text);
}

protected override async type_(
  ctx: BetaToolsetCallContext,
  input: BetaComputerTypeInput
): Promise<void> {
  await this.display.type(input.text);
}

protected override async key(
  ctx: BetaToolsetCallContext,
  input: BetaComputerKeyInput
): Promise<void> {
  await this.display.press(input.text, input.repeat ?? 1);
}
```

For `left_click`, `input.coordinate` holds `[x, y]`; null or undefined means click wherever the cursor is. Its `input.text` names a modifier to hold, such as "shift". With nothing returned, Claude reads "Clicked." The `type` tool's method carries a trailing underscore in TypeScript. `key` falls back to one press when `repeat` is absent.

**3. Construct it with `confirm` and run it.** A driver with `type` and `key` enabled needs a `confirm` callback.

```typescript
const client = new Anthropic();
const desktop = new MyDesktop(display, {
  confirm: (ctx) => askUser(`Allow the "${ctx.member}" tool?`)
});
try {
  const runner = client.beta.messages.toolRunner({
    model: "claude-opus-5-6",
    max_tokens: 1024,
    tools: [desktop],
    messages: [{ role: "user", content: "Open the calculator and compute 17 * 23." }]
  });
  for await (const message of runner) {
    console.log(message);
  }
} finally {
  await desktop.close();
}
```

This `confirm` prompts a person ahead of every call the driver runs. The tool runner handles the agentic loop, and the `finally` block closes the driver however the loop ends.